A help-desk assistant moves the pointer to the setting a user asked about. On an ordinary office monitor it hits the target. On a high-density laptop display it overshoots down and to the right, even though the developer already undoes the image resize.

On HiDPI displays, screenshot pixels differ from the logical coordinates the screen is addressed in. Undoing the resize maps coordinates from the Claude API back to screenshot pixels only. When acting on such a screen, also divide by the display scale factor. In Python:

```python
rel_x, rel_y = x / resized_w, y / resized_h
logical_x = rel_x * screenshot_w / scale_factor
logical_y = rel_y * screenshot_h / scale_factor
```

Here `resized_w` and `resized_h` are the dimensions of the image Claude processed, and `screenshot_w` and `screenshot_h` are the full capture's pixel dimensions.